Tomasz teaches evening programming classes and is preparing lab laptops for a session on interactive interfaces for AI assistants. The machines still run Node.js 18, and he needs to know whether that will do.

It won't. The class will build MCP Apps, which are interactive UI applications for the Model Context Protocol (MCP), and building an MCP App requires Node.js 20 or higher. Tomasz has to upgrade every laptop to at least version 20 before the session.

He also asks what background his students should bring. Experience with the MCP TypeScript SDK, found at `https://github.com/modelcontextprotocol/typescript-sdk`, helps a developer better understand the server-side patterns of MCP Apps. Node.js 20 is the hard requirement, while the TypeScript SDK experience is a help. Familiarity with MCP tools and resources is recommended as well.